**Q: Hook JSON shape in the plugin-dev examples?**

In "Common Hook Patterns" (`references/patterns.md`), part of the hook-development skill of Anthropic's plugin-dev plugin for Claude Code, the top-level keys of a hook configuration are event names such as `PreToolUse`, `PostToolUse`, `Stop`, `SessionStart` or `Notification`. Every event holds an array of entries, and each entry has a `"matcher"` string and a `"hooks"` array. A hook inside that array takes one of two forms: `"type": "prompt"` paired with a `"prompt"` string, or `"type": "command"` paired with a `"command"` string. This prompt-type example targets the Write and Edit tools:

```json
{
  "PreToolUse": [
    {
      "matcher": "Write|Edit",
      "hooks": [
        {
          "type": "prompt",
          "prompt": "Validate file write safety"
        }
      ]
    }
  ]
}
```